Teams on the Claude API and teams on Claude Platform on AWS see the same release status, beta, for Claude Managed Agents. Choosing a different model does not change the status of the visual tooling either. On every model, beta is the status of the Claude Console agent builder, where agents are configured and tested before being run from code.